A long-running MCP (Model Context Protocol) task sometimes has to ask the user something midway, for example a `hello_world` tool that needs a name through an elicitation. SEP-2663, the Tasks Extension proposal created 2026-04-27 (Final and kept as a historical record), delivers the question through polling. The next time the client calls `tasks/get`, the response includes the elicitation payload in a field named `inputRequests`. The server signals that the task is waiting for this answer by changing its status to `"input_required"`.